**"Waiting for verification" vs. "Verification failed" on the Linked accounts page: is either one linked? Can another admin see where I left off?**

Neither status means linked. In Anthropic's Verification Portal, both tell you that the cloud account still has to pass verification. Open the account from the **Linked accounts** page and use the button that matches its status:

| Status | Click |
| --- | --- |
| **Waiting for verification** | **Continue verification** |
| **Verification failed** | **Retry verification** |

Other admins won't see your attempt. Until verification succeeds, it's saved only in your browser, so to everyone else the account appears as not linked.